**Session persistence: the two things a resumed session brings back**

Session persistence in Claude Managed Agents (beta) has two parts. The first is the conversation history, which remains until you delete the session. The second is the sandbox checkpoint, a saved copy of the full sandbox state that is taken when the session goes idle. It covers the filesystem, installed packages, and whatever files the agent created. The parts have different lifetimes: history has deletion as its end point, while sandbox state is preserved for only 30 days after the sandbox is created.